A deployment run is the record, with ID prefix `drun_`, that Claude Managed Agents (beta) writes for every trigger attempt of a deployment, whether the attempt succeeds or fails. It allows failures to be audited independently of the session lifecycle. A successful run carries the `session_id` of the session it created, which can be followed through the event stream or webhooks. A failed run has `session_id: null` and an `error` that explains why session creation was rejected:

```json
"session_id": null,
"error": { "type": "environment_archived_error", "message": "environment `env_01abc` is archived" }
```